**Someone told me that step one for reaching a private MCP server is switching to a self-hosted sandbox. Is that a real prerequisite?**

No, the two features are independent. In Claude Managed Agents (beta), a self-hosted sandbox determines where the agent's code runs. An MCP tunnel determines how Anthropic reaches MCP servers inside your network. Neither one requires the other.

So a session can stay in Anthropic's cloud sandboxes and still get to a private MCP server by way of a tunnel. Typical cases are an MCP server that sits in front of a database, or one that fronts an internal API behind your firewall. Choose self-hosting when you want tool execution on infrastructure you control, which is a separate decision from MCP connectivity.